**Record the old CA's fingerprint (supplied MCP tunnel server certificate)**

"Record the old CA's fingerprint" opens the Claude Enterprise MCP tunnel procedure for replacing the certificate authority (CA) of a server certificate you supplied. The input is the `ca.crt` file of the CA that signed the deployed `tls.crt`. Change to the directory containing that `ca.crt`, run the command below to print its SHA-256 fingerprint, and record the output.

```bash
openssl x509 -in ca.crt -noout -fingerprint -sha256 | cut -d= -f2 | tr -d : | tr A-F a-f
```